A food-delivery assistant streams its responses and lets Claude call a weather tool. Its handler runs a JSON parser on each chunk of tool arguments and gets syntax errors on strings that stop mid-value.

Those chunks are behaving as designed. In a Claude Messages API stream, a `tool_use` content block (Claude's request to run a tool) receives deltas of type `input_json_delta`. Their `partial_json` field holds a partial JSON string:

```json
{"type": "content_block_delta","index": 1,"delta": {"type": "input_json_delta","partial_json": "{\"location\": \"San Fra"}}
```

The fragment here has no closing quote or brace, so it can't be parsed alone. The handler should join the `partial_json` strings that share a block `index` and parse the combined string after that block's `content_block_stop` event.